Before the first message of a new local session in the Claude desktop app's Code tab, look at which permission mode is active. The app remembers your mode selector choice for each folder (other than Plan, which lasts one session), and that choice beats the project's `.claude/` settings. It isn't guaranteed to beat everything, though: a default from `~/.claude/settings.json` or managed settings may still decide how the session starts. The key involved is `permissions.defaultMode`, which Desktop takes from the settings files it shares with the Claude Code CLI.